Mei is writing a Python helper for a university lab. She can already see which ready-made instructions the lab's MCP (Model Context Protocol) server offers, but she does not know how to fetch just one of them, filled in for the document a researcher picked.

Those instructions are MCP prompts, and fetching one is the job of a `get_prompt` method on the MCP client. It takes the prompt's name and a dictionary of arguments, forwards both to the session, and returns the `messages` field of whatever comes back:

```python
async def get_prompt(self, prompt_name, args: dict[str, str]):
    result = await self.session().get_prompt(prompt_name, args)
    return result.messages
```

Both keys and values in `args` are strings. The arguments get injected into the prompt function on the server, so Mei receives messages with the researcher's choice already in place.